A newsletter publishing tool uses Claude in GitHub Actions to draft changelog entries. The lead wants this to happen only from the protected main branch, never from half-finished feature work or pull requests. The jobs authenticate through Workload Identity Federation (WIF), where a federation rule matches claims in GitHub's identity token to decide which runs get an Anthropic access token. One of those claims is `ref`, with a value such as `refs/heads/main`.

Adding `"ref": "refs/heads/main"` under `claims` pins the rule to that branch:

```json
"match": {
  "subject_prefix": "repo:your-org/your-repo:*",
  "audience": "https://api.anthropic.com",
  "claims": {
    "ref": "refs/heads/main"
  }
}
```

With the constraint in place, pull-request runs and feature branches do not match. A team that ships from a release branch puts that branch's ref there in place of main.